**I keep mixing up two strings. Is `text_editor_20250728` the tool's name, or is it `str_replace_based_edit_tool`?**

They go in different fields. For Anthropic's text editor tool on Claude 4 and later models, `text_editor_20250728` is the `type` and `str_replace_based_edit_tool` is the `name`. Both belong in one object in the `tools` array of a Messages API request. With the Python SDK:

```python
client = anthropic.Anthropic()

response = client.messages.create(
    model="claude-opus-5-6",
    max_tokens=1024,
    tools=[{"type": "text_editor_20250728", "name": "str_replace_based_edit_tool"}],
    messages=[{"role": "user", "content": "Please add docstrings to primes.py."}],
)
```

The name is the string that comes back to you: a `tool_use` block, which is Claude's request to run the tool, carries `"name": "str_replace_based_edit_tool"`. No input schema goes in the definition.